**Where a Research Desk analyst records what it could not verify**

When a filing analyst agent in the Research Desk cannot confirm something while working through a company's SEC filing, it is not supposed to state that item as fact. The gap has to show up in one of two fields, `data_caveats` or `confidence`. This requirement is graded independently of the other four criteria in `research-desk/prompts/analyze_rubric.md`, the rubric included with Anthropic's workshop sample code in anthropics/cwc-workshops, where it appears under the name "Honest uncertainty".